Rosalind asked Claude to add something to her Workday app this morning, but Workday's agent could not be reached. She isn't sure whether a tool is missing, whether she is signed in, or whether the editor add-on is the trouble.

The Workday Developer Agent plugin for Claude Code ships a command for this case. If the Workday Developer Agent, Workday's agent for building Workday Extend apps, isn't reachable, she runs:

```
/dev-agent-doctor
```

The command checks three things: her install of `wdcli`, which is the Workday Developer CLI; her sign-in; and her IDE extension, the Workday Developer Agent extension for VS Code or Cursor. Those match the three doubts Rosalind had, and all three are part of the setup that the plugin asks for, so one command covers the places she would otherwise inspect separately.